The `clear_thinking_20251015` strategy, from the Claude API's beta context editing feature, overrides a model's default handling of `thinking` blocks from earlier turns. Those defaults vary: Claude Sonnet 4.6 keeps all prior thinking, while Claude Haiku 4.5 keeps it only for the turn in progress. Code that runs across multiple model classes should include the strategy and set `keep` explicitly instead of depending on the per-model default.